**`Errors_Wrong_Usage` on a third 720p stream**

An app that already has two 720p streams and attempts a third gets `Errors_Wrong_Usage`, because 720p is capped at 2 concurrent streams. The cap is tighter for 1080p, where just one video can be rendered at once. Both caps are the concurrent HD limits that the Zoom Video SDK strictly enforces, as described by the HD Video Resolution guide of the partner-built Zoom plugin in Anthropic's knowledge-work-plugins GitHub repository.